Unsure whether the marketing analysts will need a particular Claude tool, Rafael is inclined to give it to them now and remove it in spring if it seems unnecessary. He is the Claude Enterprise admin at a food distributor.

The costs favor the opposite order. Granting a surface (a place where members use Claude, such as Claude Cowork or Claude Code) later is cheap, because it is a role setting that can be added at any time. Taking one away is the expensive direction. A group that has built its workflows on a surface loses a tool it relies on, mid-work, and the admin has to manage that change with those members.

Rafael leaves the surface off the analysts' Custom role and marks it as a later phase. If their work comes to call for it, he attaches it to the role then.